"Where is the function I wrote this morning?" Devon, a mobile developer, started a Claude Code cloud session from his terminal, and Claude appears to be working on yesterday's code. His repository has the Claude GitHub App installed, and this morning's work is committed but not pushed.

A cloud session runs in a cloud VM. When launched from the terminal, that VM clones the GitHub remote of the current directory at the current branch. It doesn't copy the local checkout, so uncommitted changes and unpushed commits are absent. Devon should run `git status`, push, and only then start the session:

```
claude --cloud "Add error handling to the new login function"
```

There is an exception. If a repository has no git remote, or the Claude GitHub App isn't installed on it, Claude Code uploads the local repository instead of cloning.